Error 2 (Internal_Error) in the Zoom Video SDK for Windows results from subscribing to a remote user's video inside `onUserJoin`. At join time the video may not be ready, so this call comes too early there:

```cpp
user->GetVideoCanvas()->subscribeWithView(hwnd, aspect, resolution);
```

The Zoom plugin's Windows Video SDK reference treats the fix as a critical timing rule: move the subscription out of `onUserJoin` and make it in `onUserVideoStatusChanged` instead.